**Team style guide addendum: handling messages after the Anthropic SDK upgrades**

These rules apply to our services on the Anthropic Python SDK v2 and TypeScript SDK v1, where `MessageParam` and `BetaMessageParam` are unions with one type per role.

**Rule 1 (Python): build dicts one role at a time.** When `role` is a variable that may hold several roles, `{"role": role, "content": text}` matches no type in the union. This is a type-checking problem only, but our CI runs pyright.

```python
if role == "user":
    return {"role": "user", "content": text}
return {"role": "assistant", "content": text}
```

**Rule 2 (Python, beta): don't index `content` blindly.** pyright reports `message["content"]` on a `BetaMessageParam`. Write `message.get("content")`, or establish that `message["role"]` is not `"system"` before indexing. This too affects type checking only.

**Rule 3 (both languages, beta): `clear_at` and `output_config` go on system messages.** `BetaSystemMessageParam` is the only message type with these two fields, and user and assistant types lack them. Its `content` is optional, which is the reason for Rule 2.

**Rule 4 (TypeScript): check `role` before touching content.** A function that accepts a message of any role must test the role before it replaces or adds content blocks.

```typescript
// Not allowed without a check
const edited: Anthropic.MessageParam = { ...message, content: blocks };

// Required form
const edited: Anthropic.MessageParam =
  message.role === "system" ? message : { ...message, content: blocks };
```

**Rule 5 (TypeScript, beta): check `role` before reading `clear_at` or `output_config`.** Since only the beta system type has them, the read comes after a `message.role === "system"` test.